A small game studio's lead programmer wants players to see each other on live video inside a game that is already built in Unity. She uses Claude while coding and wonders whether there is ready-made guidance for wiring Zoom's video into a Unity project.

There is. The partner-built Zoom plugin in the anthropics/knowledge-work-plugins GitHub repository contains a skill named `zoom-video-sdk-unity`, stored at `partner-built/zoom-plugin/skills/video-sdk/unity/SKILL.md`. The plugin as a whole helps with planning, building and debugging Zoom integrations, and this skill covers Zoom Video SDK for Unity wrapper integrations. Its stated use is direct: "Use this skill when building Unity apps that integrate Zoom Video SDK wrapper APIs." To have it available, she installs the `partner-built/zoom-plugin` directory as a local Claude plugin, as the plugin's README instructs.